**Q: The `name` in `server.json` should just be my npm package name, shouldn't it?**

No. For an npm-packaged server published to the MCP Registry (in preview), `name` in `server.json` must match the `mcpName` property in `package.json`. The npm package name goes in `identifier` within the `packages` entry.

In `package.json`:

```json
"name": "@my-username/mcp-weather-server",
"mcpName": "io.github.my-username/weather"
```

In `server.json`:

```json
"name": "io.github.my-username/weather"
```

The Registry uses `mcpName` to verify that the underlying package matches the server's metadata, and its value becomes the server's name in the Registry. With GitHub-based authentication the name must begin with `io.github.my-username/`, using your own username. Add `mcpName` before publishing the package to npm.